Can a developer give Claude a set number of tokens for reasoning while using adaptive thinking? No. Claude sizes its thinking for each request, with effort as the main control over how often and how deeply, and there is no fixed budget. The parameter that expresses such a budget, `budget_tokens`, is not taken by adaptive thinking. For a Claude API integration that sets it, the extended thinking migration guidance describes how to move the code.